A bicycle manufacturer wants to sort its screening logs by product and app, and someone suggests reusing the same labels to decide which requests are trustworthy. The logs come from an AI security server that returns verdicts for Inference hooks, a feature only Claude Enterprise organizations have.

Sorting works. `source.application` names the Claude product, commonly `claude-ai`, `claude-code`, or `cowork`. `source.client` names the kind of app: `"mobile"`, `"desktop"`, `"web"`, `"cli"`, or `"ide"`, and it can be `null` or absent.

```json
"source": {
  "application": "claude-code",
  "client": "ide"
}
```

That example describes Claude Code in a code editor extension. Trust is a different matter. Both fields can depend on what the app reports about itself, which Anthropic doesn't verify. They are advisory routing metadata, suitable for grouping logs, and a security-critical policy decision must not rest on them alone.